**The "Citations" recipe**

"Citations" is a Claude Cookbook recipe by Anthropic, dated March 2024. It enables Claude to provide detailed source citations when it answers questions based on documents. The purpose of the citations is verification: they let the answers be checked. The recipe is filed under two Cookbook categories, Responses and RAG & Retrieval.